The newest version of Oksana's Claude Code plugin depends on recent Claude Code behavior, and colleagues on older installations keep reporting that it breaks. Her workaround is a bold line in the README naming the required version, which few of them read.

Claude Code 2.1.323 (November 12, 2026) added a field that enforces this: `engines["claude-code"]` in `plugin.json`, where a plugin states the range of Claude Code versions that it supports. A plugin whose range doesn't cover the user's Claude Code version is not installed, updated or loaded. Install and update also pick the newest plugin version that fits.

Oksana fills in the field for each version that she publishes. A colleague on 2.1.323 or later then receives the newest plugin version matching their Claude Code, even when it isn't her latest.